Last year, two complaints reached the communications lead at a job training nonprofit. The board treasurer said the annual report lacked detail, and a major donor said it was a wall of text. She assumes that she must disappoint one of them.

An impact report created by Claude is designed for both kinds of reader. It uses intentional typography, a cohesive color palette, professional data visualizations and a clear information hierarchy. Every section balances comprehensive data with scannable presentation, so it is detailed enough for board members who want depth and visual enough for donors who skim.

She uploads the program data and states the design standard in her prompt, for example: "Make this board-ready and donor-worthy. Include charts and visual elements that make the data immediately clear."